**My query dataset is big. I assume retraining scVI on everything together could work better, but the reference won't stay exactly as it was. Have I got that right?**

That is right. The scArches guide in the scvi-tools skill of Anthropic's bio-research plugin offers retraining on combined data as Option B of model surgery, for cases where the query is large. It notes that this does not preserve the reference exactly but may give better results.

```python
scvi.model.SCVI.setup_anndata(
    adata_combined,
    layer="counts",
    batch_key="dataset"
)
new_model = scvi.model.SCVI(adata_combined, n_latent=30)
new_model.train(max_epochs=200)
```

`adata_combined` is the concatenation of reference and query cells, with a `counts` layer and a `dataset` column set to "reference" or "query". Option A, based on `load_query_data`, remains the guide's recommended approach.